"AI Fluency for creative work", offered on Claude Academy, addresses creators, writers, illustrators, designers, musicians, and other makers. Its method for building practical AI collaboration skills is the 4D Framework, whose four parts are Delegation, Description, Discernment, and Diligence.